**`$ARGUMENTS` in Claude Code skills**

`$ARGUMENTS` is a placeholder for the content of a Claude Code skill, the instructions in its `SKILL.md` file. It stands for all arguments passed when the skill is invoked and always expands to the full argument string as typed. A skill in which no placeholder receives an argument still gets its input, because Claude Code appends the arguments in the form `ARGUMENTS: <value>`.

```yaml
---
name: session-logger
description: Log activity for this session
---

Log the following to logs/${CLAUDE_SESSION_ID}.log:

$ARGUMENTS
```